**Blocked connectors and WebFetch in a HIPAA-ready organization**

Blocking a connector stops Claude from using that connector, and the HIPAA configuration (an organization setting on Claude Enterprise plans) turns off Claude Code's WebFetch tool. Neither control limits the programs that Claude Code starts on a developer's computer, which keep the developer's access. Take Slack as an example: once the Slack connector is blocked, Claude loses that connector, yet a shell command or a hook is still able to connect to Slack.